Marisol, a computer science student who writes Java, keeps switching between a chat window and a browser, pasting search results into the chat whenever she needs current information. She would like one terminal program that looks things up on its own.

The `brave-chatbot` example for the Model Context Protocol (MCP) does this. It is an interactive command-line application in Java that combines Spring AI's MCP support with the Brave Search MCP Server. Anthropic's Claude model provides the natural language understanding. The chatbot can answer from built-in knowledge, run a Brave Search query when an answer needs information from the internet, remember earlier messages in the conversation, and combine information from several sources. It is written for MCP protocol version 2025-11-25, so it connects to servers that accept that version but not to those accepting only 2026-07-28.